Serval can either replace or extend an organization's ITSM (IT service management) system, according to its Claude Marketplace listing. In the first case, teams manage requests, incidents, problems, changes, and assets in Serval itself. In the second, Serval syncs bi-directionally with the system the organization already has. Serval is an AI-native service management platform powered by Claude.